**Q: I'm new to Latin American ecommerce. Why would BrainLogic build its Zapia shopping assistant around chat apps? What problem was it trying to fix?**

Much of the region's buying already happens in chat. According to Anthropic's case study on Zapia, over 70% of consumer transactions in Latin America involve WhatsApp, with buyers messaging sellers directly to ask questions and negotiate purchases. That habit is convenient, but it creates inefficiencies, because businesses struggle to keep up with the high volume of messages. BrainLogic launched Zapia, an AI assistant built on Claude, to streamline these message-based commerce interactions inside the familiar messaging interfaces consumers already use.